"Risk Can Change" and "Compare Risk Profiles" are two key principles in the risk assessment skill (Skill 2) of Anthropic's bio-research plugin. The first says that technical assumptions, meaning assumptions about whether technology can do what a project needs, may improve as methods advance, and that scientists should build this into their planning. The second advises evaluating multiple projects in parallel, so that their risk profiles can be compared and better choices made.